"Can we make it fit the way our team works?" a marketing lead asks after trying a desktop AI agent for a week. Her group has its own routines, and she wants to know whether the tool can be adapted to them. In Claude Cowork, Anthropic's agent for desktop work, there are three named means of customization: plugins, skills and commands. Anthropic's article of April 29, 2026, says that with these, Claude "becomes even more capable and customizable to your work environment." So they serve two purposes by Anthropic's account, adding capability and tailoring Claude to a particular setting. Plugins also appear in Anthropic's guide to deploying Claude Cowork, whose adoption maturity model ends at department-wide plugins. The marketing lead's next step is to look at plugins, skills and commands for her team.